Connecting a frame-receiving delegate to a renderer in the Zoom Windows Meeting SDK is not done with `new` or with a capitalized `CreateRenderer()`, according to the raw video capture guide in the Zoom plugin. The `IZoomSDKVideoSource*` called `videoHelper` starts as `nullptr` and is passed by address, and the delegate `videoDelegate` is deleted when the call errors or leaves `videoHelper` null. The right call, with a lowercase first letter, is the global function `createRenderer()`.

```cpp
SDKError err = createRenderer(&videoHelper, videoDelegate);
if (err != SDKERR_SUCCESS || !videoHelper) {
    std::cerr << "[VIDEO] Failed to create renderer: " << err << std::endl;
    delete videoDelegate;
    return;
}
```